API keys for Claude Platform on AWS are generated and managed in the AWS Console, not in the Claude Console. Go to **Claude Platform on AWS → API keys**, click **Generate a key**, and copy the key value. A key made in the standard Claude Console at platform.claude.com is meant for first-party API access and does not work with the Claude Platform on AWS endpoint.